**Can a pause, a connector call or a server-side tool be marked as running?**

No. Marking a call as still in progress, with its output sent afterward, is reserved in the Claude API for custom tools that the request defines. When Claude asks to pause by calling the wait tool, that call can't take a running result. The same holds when Claude calls a server tool or a tool reached through the MCP connector. A tool loop that decides which calls to make async should therefore skip server tool calls, MCP connector calls and `wait` calls.